# The sandbox and auto mode in Claude Code 2.1.346

Claude Code, Anthropic's agentic coding tool, can run commands inside a sandbox, a restricted environment that limits what those commands may do. Version 2.1.346 adjusted the sandbox in three places and extended one check in auto mode.

The first adjustment gives sandboxed commands more room. A new macOS setting, `sandbox.allowNewRepositories`, lets them clone or create git repositories inside the project when it is turned on.

The second adjustment narrows what they may touch. On both macOS and Linux, the sandbox now keeps Claude Code's own program read-only. This has a consequence for projects that install Claude Code or the Agent SDK themselves: Anthropic's changelog says to run `npm ci`, or update that package, outside the sandbox.

The third applies to Linux only and is marked as breaking. The sandbox there starts two programs, `bwrap` and `socat`. From 2.1.346 it starts the system's copies, even when other copies come first on `PATH`, the list of directories searched for commands. To use different ones, the managed settings `sandbox.bwrapPath` and `sandbox.socatPath` select them.

The auto mode change concerns hooks, which can run scripts that a user has set up. In 2.1.346, auto mode began checking Claude's edits to scripts run by the user's `PreToolUse` and `PermissionRequest` hooks.

Of the four changes, one is specific to macOS (new repositories), one is specific to Linux (the choice of `bwrap` and `socat`), and one names both systems (the read-only program). The changelog attaches no operating system to the hook-script check.